A conversation on the Claude API can keep growing after its older turns have been summarized, until it is long a second time. Its `messages` already open with a compaction block holding the earlier summary, and that does not prevent another round. Compacting again is supported for this case by compaction on demand, the beta feature where the application requests each summary.